**The gateway setting `managed.require_loaded_settings`**

`managed.require_loaded_settings` is a gateway setting that came with Claude Code 2.1.340 on December 8, 2026. It makes the gateway refuse requests from people whose Claude Code hasn't loaded the organization's settings. The same release also extended the gateway's audit events: it added sign-ins, along with the IP address and user agent of each request.